Pull requests that add instruction folders for Claude keep getting approved with a thumbs-up at a drone mapping company, and the tech lead wants a template that forces a real review. These folders are Agent Skills, and the enterprise review checklist gives eight steps to finish before deploying one from a third party or an internal contributor:

1. Read everything in the Skill directory, including `SKILL.md`, referenced markdown, scripts and resources.
2. Run scripts in a sandbox and confirm their behavior fits the stated purpose.
3. Look for adversarial instructions.
4. Search for external URL fetches or network calls.
5. Confirm that no credentials are hardcoded.
6. List the tools and commands the Skill tells Claude to run.
7. Check that redirect destinations are expected domains.
8. Verify that no data exfiltration patterns exist.

Each step becomes one checkbox in the template.